When an agent loop collapses into one Claude Batch API request, all of the loop's reasoning has to happen in that request. The August 2026 Claude Cookbook cost-optimization guide handles this for its Sonnet claim adjuster with a 16,000-token output ceiling, adaptive thinking and medium effort. It asks in the prompt for exactly one terminal (decision) tool call rather than forcing it, because a forced call would suppress thinking; the parameter left out for that reason is `tool_choice`. The Python SDK settings inside `params` are:

```python
"max_tokens": 16_000,  # one request carries the whole loop's thinking
"thinking": {"type": "adaptive"},
"output_config": {"effort": "medium"},
# no tool_choice
```